A land-surveying app has an agent whose tool returns elevation data, and one export comes to about 12 MiB. The developer doubles the size limit in the settings of the self-hosted Claude Managed Agents server, restarts, and finds that the export still doesn't get through.

The setting he changed, `mcp.max_result_bytes`, is the most bytes of one MCP tool result that a session keeps. Its default is `8388608`, or 8 MiB. A higher value doesn't help, because the server refuses any response over 8 MiB regardless. The tool's response has to come in at or under that size.

Lowering the value does have an effect. It can go down to `1024`, and the session then keeps only that many bytes of a single result while the server drops the rest. The environment variable is `CMA_MCP__MAX_RESULT_BYTES`.